**The `EventSendParams` builder is repeated all over my Rust file. Can I factor it out for a Claude Managed Agents session?**

Wrap it in a closure that captures the events handle and the session ID. Both types come from `anthropic::types::beta::sessions::events`, and the handle comes from `client.beta().sessions().events()`, whose methods add the beta header themselves.

```rust
use anthropic::types::beta::sessions::events::{BetaManagedAgentsEventParams, EventSendParams};

let events = client.beta().sessions().events();
let send = |event: BetaManagedAgentsEventParams| {
    events.send(EventSendParams::builder().session_id(&session.id).events([event]).build())
};

// Open events.stream(&session.id) before this, or early events can be missed.
send(BetaManagedAgentsEventParams::user_message("Fix the failing test")).await?;
```

The closure contains no `.await`, so finish each call with `.await?`. The same helper carries `user_tool_confirmation` and `user_custom_tool_result` events.